MCP (Model Context Protocol) lets AI applications like Claude or ChatGPT connect to three kinds of external systems. The first is data sources, such as local files and databases. The second is tools, such as search engines and calculators. The third is workflows, such as specialized prompts. Through these connections, the application can access key information and perform tasks.